# Technique: reading a workspace through a throwaway container

A session's `/workspace` in self-hosted Claude Managed Agents can be archived without entering a running sandbox. A short-lived helper mounts the storage read-only and streams a `tar` archive out. Both deployment platforms use this technique during a database restore.

## On Docker Compose

Here the helper is the standard method. Find the storage with `docker volume ls --filter label=cma-server.workspace=true`. The names follow `<project>-ws-<session-id>`, and `docker volume inspect <name>` reveals a volume's creation time. Both variables below come from the name:

```bash
project=<project>
session=<session-id>
docker volume inspect "$project-ws-$session" >/dev/null &&
docker run --rm --pull never --user 0 --entrypoint tar \
  --mount "type=volume,source=$project-ws-$session,target=/workspace,readonly" \
  "$project-sandbox" -C /workspace -cf - . > "workspace-$session.tar"
```

The copy runs only if the inspection succeeds, and it uses the `<project>-sandbox` image with `tar` as the entry point.

## On Kubernetes

The helper is a fallback for the case in which `kubectl` finds no pod for the sandbox named in `$SANDBOX`. The JSON from `kubectl -n cma get sandbox "$SANDBOX" -o json` passes through `jq`, which must be installed, and becomes a pod named `copy-workspace-$SANDBOX`. That pod takes its image from the `worker` container, idles on `sleep 3600`, has `automountServiceAccountToken: false`, and mounts the PersistentVolumeClaim `workspace-$SANDBOX` read-only. When it is ready, copy the files and remove it:

```bash
kubectl -n cma exec "copy-workspace-$SANDBOX" -- tar -C /workspace -cf - . > "$SANDBOX.tar"
kubectl -n cma delete pod "copy-workspace-$SANDBOX"
```

## After either copy

Verify the contents with `tar -tf`. The files are agent-written and untrusted: extract them in an empty directory, and keep `git` from running there, whether directly or through an editor or shell prompt.